A plugin maintainer reading incoming reports wants to know how each one is sent and where the sender's name and email come from.

In the TRES Finance plugin for Claude Code, Step 5 of the `tres-request-skill-update` skill has Claude call the TRES MCP tool `save_ai_conversation_feedback` with six arguments: `headline`, `description`, `conversation`, `tags`, `agent_name` and `agent_email`. The `description` is the full structured text from the preview, and `conversation` is a scoped, redacted excerpt of the chat.

The last two arguments come from the user's git identity, read earlier with:

```bash
git config user.name && git config user.email
```

Line 1 becomes `agent_name` and line 2 becomes `agent_email`. When git config is unavailable, the skill uses the system username for `agent_name` and leaves `agent_email` empty.